Marco, an executive assistant, asks Claude to list the messages in his "Offsite" mail folder. He counts twelve in Outlook, and Claude reports ten. When Claude tries to open one tagged message directly, it can't show the text or the attached agenda.

Sensitivity label blocking causes both results. Owners on Claude Enterprise plans can use this beta feature to block chosen Microsoft Purview sensitivity labels. When the Microsoft 365 connector opens an email with a blocked label, or one of that email's attachments, Claude gets a notice instead of the content. When it lists or searches a mail folder, or searches a shared mailbox, it leaves out emails with a blocked label and emails whose label can't be determined.

Marco should therefore treat Claude's folder list as possibly incomplete and check the two missing messages himself in Outlook.